# Handover memo: the agent loop we inherited from Claude Haiku 3.5

You are taking over a Messages API agent that edits reports and runs calculations. It was written for Claude Haiku 3.5 and is moving to Claude Haiku 5.5. Five parts of it still reflect the older model, and the same list would apply to code built for Claude Haiku 3.

**Calculations.** We declare `code_execution_20250522`, the code execution version that runs Python only. Claude Haiku 5.5 takes `code_execution_20250825` and the versions after it, so pick one of those.

**File edits.** Switch the text editor tool to `text_editor_20250728`. Its tool name is `str_replace_based_edit_tool`, and our dispatcher has to match on that name. The `undo_edit` command doesn't exist in this version, so remove that branch and any prompt line that mentions it.

**End of a response.** The `stop_reason` field says why a response ended. Our loop has no case for `refusal` or for `model_context_window_exceeded`, and it needs both.

**String arguments.** Starting with Claude 4.5 models, a tool call's string parameters retain any newline at the end. We look up report sections by exact title, so `"Summary\n"` from Claude Haiku 5.5 would miss the key `"Summary"`. Make the lookup tolerate it.

**Prompts.** Claude 4 and later models, Claude Haiku 5.5 among them, write more concisely and directly, and they need to be told explicitly what to do. Our system prompt says only "help with the report." Reread it and spell out what we expect, such as a short explanation of each edit.